The `managed-agents-2026-04-01` header opens access to Claude Managed Agents in beta, and deploying self-hosted workers depends on it. A self-hosted worker is the process that claims sessions from an environment's queue, either as an always-on poller or as a handler triggered by a webhook. The header is required, with this exact value:

```text
managed-agents-2026-04-01
```

The requirement holds on the Claude API and on Claude Platform on AWS, for all models.